Credentials are what's at stake when the wrong Terraform provider gets installed, since a provider executes with the credentials of the user who runs it. An imitation with a name close to Anthropic's should therefore be rejected, however plausible it looks. In `required_providers`, exactly one source address is official for the beta Anthropic Terraform provider, and it is `anthropics/anthropic`.